**How would I pull just the expired and accepted invites for a Claude Enterprise org? Comma-separated filter?**

Repeat the parameter instead. The Admin API's invite list takes `statuses[]` once for each state you want:

```
GET /v1/organizations/invites?statuses[]=expired&statuses[]=accepted
```

An invite in this list is in one of three states: `pending`, `accepted` or `expired`. With no filter, the endpoint returns invites in all three. A single state needs the parameter just once, as in `statuses[]=pending`. Results are ordered with the most recent invite first. Make the call with an Enterprise Admin API key that has the `read:members` scope.